`allowedMcpServers` is the Claude Code setting that allowlists the MCP (Model Context Protocol) servers users can add. Claude Code blocks any server that doesn't match an entry, and this covers plugin servers as well as servers that a user passes with the `--mcp-config` flag. The list is not universal, because some servers skip it; entries in `managedMcpServers` are one example.